**Validate External Key (Anthropic beta Organization API)**

Validate External Key checks an external key config against the customer's KMS (key management service). The endpoint belongs to Anthropic's beta Organization API and is a `POST` to the `validate` path under the ID of the config being checked:

```
POST /v1/organizations/external_keys/{external_key_id}/validate
```